Ngozi leads a support team and inherited a Claude prompt for drafting replies to customers. Halfway down sits an old complaint followed by someone's response, with no label and no comment. A new colleague mistook it for leftover text.

That text was meant as an example, a sample input/output pair for one-shot prompting. Three practices govern how to present one: use XML tags to structure it clearly, be explicit about what is being shown to Claude, and explain why the example is good when that is not obvious. Her cleaned-up version follows each:

```
Here is a example input with an ideal response
<sample_input>
My order arrived with a cracked lid.
</sample_input>
<ideal_output>
I'm sorry about the cracked lid. A replacement ships today.
</ideal_output>

This reply is short, names the problem, and states the next step.
```